The MCP Scientific Computing Interest Group performs what its charter calls cross-domain use-case determination. It collects requirements for the Model Context Protocol (MCP) from physics, chemistry, biology, earth and climate science, astronomy, and engineering. From that collection the group identifies the requirements that recur, meaning those that appear across these fields.